During a Zoom call with volunteers, a food bank coordinator notices a small icon she has not seen before and asks what it is telling her. It may be the Active Apps Notifier (AAN). The zoom-oauth skill of the Zoom plugin in anthropics/knowledge-work-plugins describes the AAN as an in-meeting feature that shows which apps have real-time access to content. It appears as an icon with a tooltip, and the tooltip gives three things: information about the app, the type of content being accessed, and the account that approved it. Support begins with Zoom client 5.6.7 and later, and with Meeting SDK 5.9.0 and later. The coordinator can read the tooltip to learn which app is involved and who approved it.